# Case study: clearing a backlog of limit requests

An operations team at a Claude Enterprise organization had members asking for higher spend limits faster than anyone reviewed them. The team moved the routine cases to a scheduled job built on the Spend Limits API and the Python SDK. That API is not available to Claude Platform (Claude Console) organizations.

The job first collects what is waiting, using an Enterprise Admin API key with `read:spend_limits`:

```python
import anthropic

client = anthropic.Anthropic()

increase_requests = client.beta.organization.spend_limits.increase_requests.list(
    status=["pending"], limit=100
)
```

The first draft looked up every requester's limit separately. That step was removed, because each pending request already names the member in `actor.user_id` and carries a live `spend_summary` holding the current effective `amount` and `period_to_date_spend`.

The approval policy belongs to the organization. This team approves automatically when the member's current `amount` is below a threshold and sends larger caps to a person.

Resolving a request needs `write:spend_limits`. A request contains no requested amount, so approval supplies the new cap as a string in minor units. In USD, `"75000"` is $750.00:

```python
increase_request = client.beta.organization.spend_limits.increase_requests.approve(
    "slir_01AbCdEfGhIjKlMnOpQrSt", amount="75000", suppress_notification=True
)
```

A refusal goes to the deny endpoint with the same request ID:

```python
increase_request = client.beta.organization.spend_limits.increase_requests.deny(
    "slir_01AbCdEfGhIjKlMnOpQrSt", suppress_notification=True
)
```

Both calls pass `suppress_notification=True` (`suppress_notification: true` outside Python) because the team's own ticketing system tells the requester the outcome. An organization without its own notification step has no reason to pass it.